A researcher may need to work out which angles to pursue, pull findings together, draw insights from data, or understand a set of dense documents. Each of these jobs falls under research and analysis, an area where Anthropic's assistant Claude can help. For the document case, the researcher uploads the files and Claude assists in making sense of the complex information inside them.